**Is there a sample OKR in Anthropic's metrics-review skill? I'd like to see what a good one looks like.**

Yes. The metrics-review skill in Anthropic's product-management plugin gives this illustration of an OKR (an Objective with its Key Results):

```
Objective: Make our product indispensable for daily workflows

Key Results:
- Increase DAU/MAU ratio from 0.35 to 0.50
- Increase D30 retention for new users from 40% to 55%
- 3 core workflows with >80% task completion rate
```

The objective is qualitative and names no metric. Two of the Key Results move a metric from a baseline to a target: the DAU/MAU ratio (the fraction of monthly active users who come back daily) and D30 retention (the share of users returning after 30 days). The third sets a task completion rate to reach on core workflows. These numbers are example values.